**Sender workspace check in Grid-shared Slack channels**

Before acting on a request in a Slack channel shared across workspaces in an Enterprise Grid, Claude looks at which workspaces the sender belongs to. It needs to confirm that the sender's workspace is part of the Claude organization that the conversation uses. When that confirmation fails, the sender gets a notice that nobody else in the channel sees. In Claude Tag, that notice begins "Claude can't work with you in this conversation" and suggests asking the workspace's admin which Claude organization it is connected to.